`config/mcp-proxy.yaml` is the configuration file for the proxy container in the MCP tunnels quickstart for Claude Platform (research preview), a local Docker Compose setup that connects Claude to a private MCP server. It sets the listen address, the tunnel's domain, the TLS certificate and key paths, and a map of routes. On macOS or Linux, with `TUNNEL_DOMAIN` exported, it is written like this:

```bash
cat > config/mcp-proxy.yaml <<EOF
listen_addr: ":8080"
tunnel_domain: ${TUNNEL_DOMAIN}
tls:
  cert_file: /data/tls.crt
  key_file: /data/tls.key
routes:
  echo: http://hello-mcp:9000
EOF
```